**Claude for Outlook data deletion when a sign-in ends**

Claude for M365 deletes Claude for Outlook data from the storage it is using when a user signs out or an account switch happens. The deleted data cannot be recovered, because no server keeps a copy to restore it from. Conversations in Excel, PowerPoint, and Word are kept, and so are memory notes. In Claude for Government, and on third-party platform connections not managed from the Enterprise Admin Console, only signing out triggers this deletion.